**Retiring a machine that an `sshHostCommands` entry created**

An `sshHostCommands` entry makes remote machines that Claude Desktop can connect to automatically. Before one is deleted, each user should follow these steps:

1. In the sidebar, archive each session whose details panel shows the machine's host, and leave those sessions archived.
2. If it is the entry's newest machine, create another machine or remove the entry.
3. Delete any remaining SSH connection to the machine, or remove its entry in `sshConfigs`, the key for saved connections.
4. Quit and reopen Desktop, which closes its connection to the machine.